**Q: I need a different encryption key or user profile on an `anthropic_beta_workspace` that already has one. How does Terraform handle that, especially when the new ID comes from a resource created in the same plan?**

In the Anthropic Terraform provider, `external_key_id` (the customer-managed encryption key configuration) and `user_profile_id` (the attached user profile) cannot be changed once set, and a plan that changes either one fails. To use a different value, create a new workspace as another `anthropic_beta_workspace` resource and move over to it.

A value that isn't known until apply, such as the `id` of a resource that the same plan creates, does pass the plan. If it turns out to be different, the apply fails and the workspace stays as it is.